**Q: If I get a pull request merged into the Anthropic Terraform provider, am I on the hook for helping people who use my code afterward?**

No. Section 6 (Support and Warranties) of the Individual Contributor License Agreement v2.2, the CLA.md file in the anthropics/terraform-provider-anthropic repository, says contributors are not expected to provide support for their Contributions "except to the extent You desire to provide support." A Contribution is an original work of authorship, including modifications or additions to existing work, that you intentionally submit to Anthropic, PBC for inclusion in, or documentation of, its products. The agreement leaves three options open: you may provide support for free, for a fee, or not at all.